Priya administers the repositories of a game studio and has three wishes for pull request sign-off. Changes to the save-file folder need a senior engineer, very large changes need extra eyes, and anything that alters what a player sees needs a designer. The third wish fits no folder name or line count.

Rules in Claude Approvals (public beta, Team and Enterprise plans) can decide from three kinds of input, and her wishes map onto them:

- **Paths** are the files the pull request changes, which covers the save-file folder.
- **Facts** are details of the pull request itself, such as how many lines changed or who opened it, which covers size.
- **Classifiers** give the answer to a question about the change.

A classifier is the choice for what paths and facts can't express, so Priya uses one for the player-visible question. Each classifier run that calls a model is billed to the organization's usage credits.